Ilse administers desktops for a construction company and wants the spending percentage above the message box to stand out as a team nears its limit. She tried the terminal code for bold, and the text looked the same gray as before.

Status line text in Claude Desktop on third-party (3P), version 4.4212.0 or later, is gray by default, and codes such as bold have no effect. Color does work: ANSI codes `31` to `36` and `91` to `96` show red, green, yellow, blue, magenta and cyan, and `0` or `39` returns to gray. Other colors show gray. On her Macs, the program named in the `sessionStatusLine` key colors the percentage yellow with `33` and resets the rest:

```sh
#!/bin/sh
printf '\033[33m82%%\033[0m of $500 used this month\n'
```